**The Claude apps gateway started cleanly after I added group names to my upstreams, so they must be valid, right?**

A clean start doesn't show that. The gateway never checks the entries in an upstream's `groups` list against your identity provider (IdP), so a misspelled group name loads without any warning. Write each entry exactly as the IdP sends it in the groups claim, which is the same claim that `match.groups` reads. If the IdP sends `payments-eng`, the upstream needs `groups: [payments-eng]`. With a typo, the team's developers don't match that entry and so don't reach the upstream through it. Compare your entries with the claim's real values yourself. Upstream `groups` lists need Claude Code v2.1.314 or later on every replica.